A message saying you no longer have access, shown on an old artifact link or on a preview in a moved chat, can appear after a personal Claude account joins a Team or Enterprise organization. The explanation is that contents of your Artifacts tab were recreated as private copies under new links, which happens only when the organization makes artifacts available to you. Not every artifact gets a copy, since those that store data, including Claude Data artifacts, and a few other kinds are left behind.